**Sizing cluster capacity for an invoice-processing agent**

A logistics company runs self-hosted Claude Managed Agents with its sandboxes on Kubernetes. The team wants an agent to open attached freight invoices and hand back a cleaned spreadsheet, and the platform engineer needs to know whether this changes pod sizing.

It does. The Files API, in preview on self-hosted servers, lets the server copy files into and out of sandboxes: attached files land read-only in `/mnt/session/uploads`, and clients can download what the agent writes under `/mnt/session/outputs`. On Kubernetes, that copying is done by an extra container in every sandbox pod. The container raises each pod's limits by 0.5 CPU and 128 MiB of memory. An engineer planning for 20 concurrent sandbox pods would therefore add 10 CPU and 2,560 MiB to the total limits before turning copying on.